# How to Build and Test a Validation Plugin with plugin-dev

The plugin-dev plugin (Plugin Development Toolkit) for Claude Code describes, in its README, a use case for a plugin that validates file writes. The work centers on hooks, the event-driven automation that responds to Claude Code events such as PreToolUse or Stop.

**Step 1: Create the hooks.** Ask Claude Code, "Create hooks that validate all file writes for security." The hook-development skill answers this request and comes with examples.

**Step 2: Test before deploying.** For the request "Test my hooks before deploying," the README points to two of the utility scripts included with hook-development. The first validates the structure of hooks.json, and the second tests a hook with sample input before deployment:

```bash
./validate-hook-schema.sh hooks/hooks.json
./test-hook.sh my-hook.sh test-input.json
```

A third utility from the same skill lints a hook script for best practices:

```bash
./hook-linter.sh my-hook.sh
```

These checks match the testing practices that the plugin-dev skills emphasize: validate configurations before deployment, test hooks with sample inputs, and use debug mode, which is started like this:

```bash
claude --debug
```

**Step 3: Organize the files.** Ask, "Organize my hooks and configuration files." The plugin-structure skill, which covers plugin organization and manifest configuration, shows the best practices.

**Step 4: Document the result.** The README's use case ends at step 3, but the toolkit's documentation practices apply to the finished plugin: write a clear README file, document the environment variables, and include usage examples.